**Q: Modeling our schema for linked billing with Claude Platform OAuth. How does Anthropic's side know which of *our* customers a linked organization belongs to?**

Through a user profile. In Claude Platform OAuth (beta), a user profile is a record that lives in your own Claude organization, meaning your company's organization account with Anthropic, and it stands for one of your customers. When a customer links for billing, the resulting connection ties their Claude organization to one of those profiles.

So the chain is your customer, your user profile for them, the connection (ID prefix `ocon_`), and their Claude organization. If that organization is already linked to your app through a different profile, or the profile is already linked through a different organization, you get the `user_profile_already_linked` error.